**Uploading a file to Claude with a gcloud access token**

A Claude file upload can be authorized with an access token printed by the gcloud command-line tool. In that form of the request, the URL itself carries the project (`$ANTHROPIC_GOOGLE_CLOUD_PROJECT`) and the workspace (`$ANTHROPIC_GOOGLE_CLOUD_WORKSPACE_ID`), while the file is sent as the multipart form part `file`. The platform this applies to is Google Cloud (Anthropic managed), and its curl example reads:

```bash
curl https://claude.googleapis.com/v1/projects/$ANTHROPIC_GOOGLE_CLOUD_PROJECT/locations/global/workspaces/$ANTHROPIC_GOOGLE_CLOUD_WORKSPACE_ID/invoke/v1/files \
    -H 'Content-Type: multipart/form-data' \
    -H 'anthropic-version: 2026-10-21' \
    -H "Authorization: Bearer $(gcloud auth application-default print-access-token)" \
    -F 'file=@/path/to/file'
```